An operations analyst has already opened a conversation with her agent from the terminal and now needs to say something to it without switching to a browser. With the preview `ant` CLI, a message goes to a Claude Managed Agents session through `ant beta:sessions:events send`. The `--session-id` flag names the session, and `--event` carries a JSON event of type `user.message` whose content is a list holding a text item. The Code with Claude workshop "Agents that remember" uses this form:

```bash
ant beta:sessions:events send --session-id "$SES_B" \
  --event '{"type":"user.message","content":[{"type":"text","text":"What features did they announce at the CMA talk? Give me the go link for my notes."}]}'
```

She swaps in her own session ID and text. The workshop reads replies by streaming the session's events or opening it in the Console.